`/claude-api migrate`, part of the `claude-api` Agent Skill, cleans up beta headers that the target Claude model doesn't require. Examples are `effort-2025-11-24`, `fine-grained-tool-streaming-2025-05-14` and `interleaved-thinking-2025-05-14`. It also switches calls back from `client.beta.messages.create()` to `client.messages.create()`. The equivalent switches in four SDKs with their own spelling are:

```text
Go:   client.Beta.Messages.New()        → client.Messages.New()
Java: client.beta().messages().create() → client.messages().create()
C#:   client.Beta.Messages.Create()     → client.Messages.Create()
PHP:  $client->beta->messages->create() → $client->messages->create()
```